The "Zoom Video SDK Environment Variables" reference, in the video-sdk skill of the Zoom plugin for Claude in Anthropic's knowledge-work-plugins repository, closes with notes that point to platform-specific variants. Four platforms are listed there, each with its own env vars entry: Android, iOS, macOS and Unity.